The `cold-start-interview` skill in Anthropic's ai-governance-legal plugin (claude-for-legal repository) has a pacing rule titled "Assume the answer exists somewhere." When a question seeks information that is probably already written down, the skill tells Claude to prompt for a link or a paste before asking the user to type from memory. Its examples are a company description, playbook, escalation matrix, style guide, handbook, jurisdiction list and matter portfolio. For anything longer than a sentence, the default ask is "Paste a link or a doc, or give me the short version."